A comic-book subscription service takes an hourly snapshot of the networks permitted to call Claude and diffs them. The diffs show what changed but never who did it.

A Claude Console organization has no record of who changed its IP allowlist unless the Compliance API is set up. Once it is, the Compliance API's Activity Feed records each range that a request adds or removes, which covers writes made through the beta IP allowlist Admin API (header `admin-ip-allowlist-2026-10-22`).

Monitoring the feed has one gap to close. A write replaces the whole list, and it can drop the range of the very system that reads the feed. That watcher would then be blocked at the moment it matters. The developer should raise an alert whenever the feed reader receives a 403, in addition to alerting on unexpected additions and removals.